**List format of the redact and strip settings**

`SELF_HOSTED_AGENT_PROXY_REDACT_HEADERS`, `SELF_HOSTED_AGENT_PROXY_REDACT_QUERY_KEYS` and `SELF_HOSTED_AGENT_PROXY_STRIP_HEADERS`, the variables that keep values out of the checks Claude Code's self-hosted Agent Proxy sends to Anthropic, each take a comma-separated list of names. Only the strip setting accepts a prefix ending in `*`. In the two redact settings, write every name in full.

```sh
SELF_HOSTED_AGENT_PROXY_REDACT_HEADERS=Cookie,X-Api-Key
SELF_HOSTED_AGENT_PROXY_REDACT_QUERY_KEYS=api_key
SELF_HOSTED_AGENT_PROXY_STRIP_HEADERS=X-Original-*,X-Rewrite-URL
```